**Returning early from a remote MCP tool**

Returning early means that a long-running tool on a remote MCP server hands back a result before four minutes have passed, whether or not its work is complete. It applies when people use the tool from the Claude app on the web or desktop, where four minutes is the limit on the total time of a call. The remaining work is left for later calls to the same tool.